# Dialogue: a front-end demo that the Claude API refuses

**Priya:** My demo page calls the Claude API straight from the browser and gets a 401. I'm about to make a new API key.

**Tom:** Read me the message first. A 401 is `authentication_error`, and it normally does mean the credential is bad, for instance a malformed, revoked or expired key. There is one exception.

**Priya:** It starts with `CORS requests are not allowed for this Organization`.

**Tom:** That's the exception, and your key is not the cause. Browsers add an `Origin` header to the request, and some setting on our organization or workspace blocks requests that come directly from a browser.

**Priya:** Does the message say which setting?

**Tom:** The ending narrows it down. `because of custom retention settings` shows up only for data retention arrangements, zero data retention (ZDR) being one. Every other setting that blocks browser requests gives `because of its settings`.

**Priya:** Mine has the second ending. Can I adjust the request in JavaScript?

**Tom:** Nothing you alter in the browser request will get it through, whichever ending you see. Have the page call our own back end, and send the Claude request from there.

**Priya:** And if the back end gets refused too?

**Tom:** Go by the status. An ordinary 401 sends you back to the credential. A 402 `billing_error` is a billing or payment matter, so check the payment details in the Claude Console at https://platform.claude.com. A 403 `permission_error` means the key isn't allowed to use that resource, so look at organization access and workspace settings in the Console.